**I expected four separate tools for viewing, replacing, creating and inserting, but Claude keeps calling one name. How do I tell the operations apart?**

All four go through a single tool, `str_replace_based_edit_tool`, which is the Claude API's text editor tool. The operation is named in the `command` field of the call's `input`, and the target is in `path`. A Python handler reads both from `tool_call.input` and branches with `match`:

```python
def handle_editor_tool(tool_call):
    input_params = tool_call.input
    command = input_params.get("command", "")
    file_path = input_params.get("path", "")

    match command:
        case "view":
            # Read and return file contents
            pass
        case "str_replace":
            # Replace text in file
            pass
        case "create":
            # Create new file
            pass
        case "insert":
            # Insert text at location
            pass
```

Replace each `pass` with your own file operation, and validate `file_path` before using it, since the tool reaches your local filesystem.